Did the request ever leave the machine? That question separates configuration problems on Claude Platform on AWS, where Anthropic runs the Claude API behind AWS IAM access control. The two steps of this Python program fail for different reasons:

```python
from anthropic import AnthropicAWS

client = AnthropicAWS()  # throws here: region or workspace_id is missing
client.messages.create(  # 403 here: the request reached the server
    model="claude-opus-5-6",
    max_tokens=1024,
    messages=[{"role": "user", "content": "Hello"}],
)
```

An exception at the constructor means nothing was sent, and the fix is to supply the missing value. After a 403, look for an incorrect `workspace_id` or an IAM action that the calling principal has not been granted.